**Claude Fable 5.2 returns a thinking block, no text, `stop_reason: "max_tokens"`. Same request was fine on Claude Fable 5.1. Cause?**

Your token limit ran out during thinking. Thinking tokens count toward `max_tokens`, so with a small limit a Messages API response from `claude-fable-5-2` can end after the `thinking` block, before any text is written.

Check whether your prompt has a line telling the model not to deliberate. Such a line usually keeps Claude Fable 5.1 from thinking, which may be why the small limit fit before. It doesn't keep Claude Fable 5.2 from thinking at `medium` effort and above.

There are two fixes. Raise `max_tokens` so that thinking and the answer both have room, or choose a lower level for effort, the parameter that controls how deeply the model thinks.